**The sample server API key: Kubernetes and Docker Compose compared**

The sample server API key of self-hosted Claude Managed Agents, `<pick-a-strong-server-api-key>`, is publicly known. When you upgrade from 0.17.0 or earlier, the new release won't start with it. Replace it on the running release while no session is running.

On both platforms, stop clients and your own workers, wait so that sandboxes save their memory store files, generate a key with `openssl rand -hex 32`, and save the logs, which the restart erases. Finally, give clients the key and start them and your workers. Clients still sending the sample key get a `401`.

| Step | Kubernetes | Docker Compose |
| --- | --- | --- |
| Prepare | Turn off automated sync (Argo CD, for example) until everything runs and the tool's source matches the deployment | Unset three variables, which Compose would pass to the server for model calls. Set `COMPOSE_FILE` for extra files and `COMPOSE_PROJECT_NAME` for a custom name |
| Wait | `sandbox.idleTimeout` plus 1 minute: 6 minutes by default, 31 on 0.15.0 or earlier | `CMA_SANDBOX_MAX_IDLE` (running release's `.env`) plus 1 minute: 2 minutes by default |
| Set `CMA_SERVER__API_KEY` | `cma-server-keys` Secret (earlier name `cma-onprem-server`), that value only, since it also holds the encryption key | Old and new `.env` |
| Restart | Scale the server Deployment to zero, then up once its pods are gone | `docker compose up -d` |

```bash
# Kubernetes
kubectl -n cma-server logs -l anthropic.com/role=server --prefix --tail=-1 > incident.log

# Docker Compose: terminal setup, then logs from the running release's directory
unset ANTHROPIC_BASE_URL ANTHROPIC_API_KEY ANTHROPIC_AUTH_TOKEN
export COMPOSE_FILE=docker-compose.yml:docker-compose.egress.yml
docker compose logs --no-color > incident.log
```

`COMPOSE_FILE` must list every file, including any `docker-compose.override.yml`. Someone may have used the sample key, so revoke environment keys you don't recognize and check agents and vault credentials for changes.